# Is the Research Document Finished? A Review Guide for Initiating-Coverage Task 1

The initiating-coverage skill, in the equity-research plugin of Anthropic's financial-services repository, defines what a successful Task 1 (Company Research) document delivers. A reviewer can turn its criteria and template into a series of checks.

**Is it the right size?** The target is 6,000-8,000 words, and the skill says to verify the count. Each of the 9 required sections should be included with its own target word count.

**Does it analyze?** Description alone falls short of the criteria. The document should offer substantive analysis, rest on specific examples and quantitative data, and cite every source properly.

**Is the leadership covered as the template requires?** Look for 3-4 key executives, each introduced by name and title and given a 300-400 word bio. A governance section should follow those bios. One stated goal is that a reader can understand the quality and track record of the management team.

**Are all four kinds of risk present?** The Risk Assessment template expects described risks in these numbers: company-specific, 4-6; industry/market, 3-4; financial, 2-3; macroeconomic, 2-3. A reader should come away knowing the key risks to consider.

**Can a reader explain the business afterward?** Beyond management and risks, the skill names three more things that the document should make understandable: what the company does and how it makes money, where it stands competitively, and how large its market opportunity is.

If any answer is no, the draft does not yet match what the skill asks of Task 1.